Comparing two entries in Anthropic's Verification Portal, a developer for a warehouse-robotics dashboard notices that the company's AWS account has a button for verifying it again while its Azure subscription has none, and suspects a bug.

This is expected for linked cloud accounts, the cloud accounts that an organization has proved it administers. The **Refresh** button appears only for an AWS account or Google Cloud project that was linked with the standard "Link a cloud account" steps. An Azure subscription doesn't get it, and neither does an account that was linked another way. To use it, open the account on the portal's **Linked accounts** page and click **Refresh**. The refresh verifies the account again and links its new Claude Platform organization to yours. Because you can't undo that link yourself, check for reasons to wait before clicking.